**Launching an evaluation run**

Once the pipeline functions are written, launching a prompt evaluation against Claude means getting the saved test cases into memory and handing them to the main function. The `results` variable then receives one entry per test case. Claude Academy's "Claude with Amazon Bedrock" course does this in Python by reading the cases with the `json` module from a file named `dataset.json` and calling `run_eval`, its dataset-level orchestrator.

```python
with open("dataset.json", "r") as f:
    dataset = json.load(f)

results = run_eval(dataset)
```